The audit-xls skill in Anthropic's anthropics/financial-services repository (earnings-reviewer agent plugin) adds one element to its report when the audit runs at model scope, meaning the whole workbook. Claude is told to place a summary line ahead of the findings table. The line states the model type (DCF, LBO, 3-statement and so on), an overall rating of Clean, Minor Issues or Major Issues, and the counts of critical, warning and info findings.

```
Model type: [DCF/LBO/3-stmt/...] — Overall: [Clean / Minor Issues / Major Issues] — [N] critical, [N] warnings, [N] info
```